The Maryland Community Compass MCP server is how the State of Maryland's neighborhood development platform exposes tools to Claude. It offers more than 20 of them, all read-only, and with them Claude can answer questions about any Maryland address, parcel, or geography. No authentication is required to use the server. One condition does apply: requests must come from a US-based network.